AnythingMCP, a Claude marketplace plugin for turning business APIs into tools Claude can use, comes in two forms: self-hosted, under the AGPL license, or as a cloud service. Its listing describes it as EU-hosted in Frankfurt and as GDPR-ready. The listing also gives its origin, saying it was built in Freiburg, Germany.